**Q: Need a system ripgrep for Claude Code on a Mac, an Ubuntu server and an Arch laptop. Commands?**

Each platform uses its own package manager. On macOS:

```bash
brew install ripgrep
```

On Ubuntu or Debian:

```bash
sudo apt install ripgrep
```

On Arch:

```bash
pacman -S ripgrep
```

You need this when the `ripgrep` binary bundled with Claude Code doesn't run and the Search tool or `@file` mentions stop finding files. After installing, set `USE_BUILTIN_RIPGREP` to `0` on each machine, in your shell environment or in the `env` block of `settings.json`, so that Claude Code switches to the package you installed.